**Letting a host's model configuration win over a stale managed pin**

An outdated model pin in managed settings could conflict with the models chosen by a platform that embeds Claude Code. To resolve this in the host's favor, Claude Code can skip managed model-selection keys like `model`, `fallbackModel`, and `modelOverrides` from any managed source, along with managed `env` variables like `ANTHROPIC_MODEL` and the `ANTHROPIC_DEFAULT_*_MODEL` family. The managed `availableModels` allowlist keeps applying except when the host provides one itself. All of this happens when the host platform sets the environment variable `CLAUDE_CODE_PROVIDER_MANAGED_BY_HOST`.